**`permissionDecision: "deny"` in a `PreToolUse` hook**

`"permissionDecision": "deny"` is the value with which a `PreToolUse` hook in the Claude Agent SDK for Python blocks a tool call. A hook is a Python function invoked by the Claude Code application and used with `ClaudeSDKClient`. The decision is nested under `"hookSpecificOutput"`, beside `"hookEventName"` and `"permissionDecisionReason"`. When the hook does not block the call, it returns an empty dict, `{}`.

```python
async def check_bash_command(input_data, tool_use_id, context):
    command = input_data["tool_input"].get("command", "")
    if "foo.sh" in command:
        return {
            "hookSpecificOutput": {
                "hookEventName": "PreToolUse",
                "permissionDecision": "deny",
                "permissionDecisionReason": "Command contains invalid pattern: foo.sh",
            }
        }
    return {}
```